**Can I work with my Attio CRM from inside Claude?**

Yes. Attio has a listing in the Claude marketplace, and its one-line summary is "Search, manage, and update your Attio CRM from Claude". Attio is a CRM, a system that holds a team's contacts, companies and deals. The integration covers reading that data as well as changing it: among its tools are `search-records` for finding entries, `create-record` for adding them and `update-record` for editing them. You add it with the "Add to Claude" button on the listing page, at claude.com/marketplace/plugins/attio. The button opens in a new tab.